Sipho is building a Claude Code plugin for his game studio. He wants a validation script to run before a task completes, and he doesn't want to hard-code a folder path from his own laptop.

The made-up `code-quality` plugin in plugin-dev's plugin-structure skill (anthropics/claude-plugins-official) handles both with a `Stop` hook in `hooks/hooks.json`:

```json
"Stop": [
  {
    "matcher": ".*",
    "hooks": [
      {
        "type": "command",
        "command": "bash ${CLAUDE_PLUGIN_ROOT}/hooks/scripts/validate-commit.sh",
        "timeout": 45
      }
    ]
  }
]
```

The matcher is `".*"`, the type is `"command"` and the timeout is 45. `${CLAUDE_PLUGIN_ROOT}` is the portable path reference to the plugin, so the command names the script by its place inside the plugin. The example's `validate-commit.sh` validates code quality before task completion, running ESLint on changed `.js` and `.ts` files and Pylint on changed `.py` files.